**How to block Claude Code's Artifacts server from 2.1.337 onward**

An organization that wants Claude Code's own Artifacts server blocked has two controls that work for it: `deniedMcpServers` and the organization's Artifacts setting. A third setting used to block the server as well, until the Claude Code release of December 4, 2026 (version 2.1.337) removed that effect. The setting that no longer stands in the way of the Artifacts server is `allowedMcpServers`.